The cold-start-interview skill in the ai-governance-legal plugin (anthropics/claude-for-legal) ends by telling users that their practice profile, the configuration file recording the team's AI governance positions, improves with use. It says that a skill output that feels off usually points to a position to tune, and that the output will indicate which one. Users can say "update my playbook to prefer X" or "change my escalation threshold to Y", and the relevant skill writes the change.